A machine learning engineer has rewritten the prompt for a document-sorting agent and is also considering a different model. His difficulty is proof: a few hand-picked test inputs do not show whether the change holds up against what real users send. Datadog Agent Observability offers two tools for this stage. The first is structured experiments. The second is evaluation datasets generated from production traces, meaning that the test material comes from records of the agent's live runs. With these, a team can build, validate and benchmark three kinds of things: prompts, models and configurations. He could test both the new prompt and the candidate model against data drawn from real traffic before releasing either. Datadog presents the capability on its Claude Marketplace listing under the claim that it helps teams "ship reliable AI agents faster".